An accountant reconciling cloud costs asks where the company's spending on Claude in Microsoft Foundry will show up. It lands on the Azure bill. Behind that charge, consumption is metered every hour in Claude Consumption Units (CCUs), the denomination Foundry uses for Claude usage. The channel that the billing runs through is the Azure Marketplace.